**Zoom Meeting SDK Web error 4012**

Error 4012, NOT_ALLOW_ANONYMOUS_JOIN, is the Zoom Meeting SDK for Web's refusal of an anonymous join. The Zoom plugin's error-code reference, in Anthropic's knowledge-work-plugins repository, shows it arriving with `meetingStatus` 3:

```json
{
  "meetingStatus": 3,
  "errorCode": 4012,
  "errorMessage": "Anonymous joins are not allowed for this SDK app. Authenticate the Zoom user and provide a ZAK or OBF token."
}
```

Either of two tokens clears it. A developer can generate an OBF token (an App Privilege Token) through the Zoom API, or fetch the user's ZAK token from `/users/me/zak`. The token then goes into the matching join parameter, `obfToken` or `zak`.